A developer of film-subtitling software knows she wants a cheap Claude model and a powerful one to cooperate, but her design notes keep flipping on which should call the other.

The way to settle it is to ask what gets handed off. Claude Platform has two common multimodel patterns, and they pass different things:

| Pattern | Who hands off | What moves | Who receives it |
| --- | --- | --- | --- |
| Executor-advisor | Executor | Hard decisions | Advisor |
| Orchestrator-worker | Orchestrator | Bulk work | Lower-cost workers |

If her tool translates line by line and only sometimes hits an untranslatable pun, the handoff is a hard decision, so an executor escalates to an advisor. If it plans a whole season and then needs thousands of lines processed, the handoff is bulk work, so an orchestrator delegates to workers. Both are detailed in "Optimizing for cost and intelligence".